API tracing alone doesn't produce tool spans when Managed Agents tools execute on infrastructure that you host. In that arrangement the Anthropic SDK creates the spans, in the process that runs the environment worker (Python, TypeScript, or Go). That process needs SDK tracing configured, and the spans need a way out: network access to the observability platform or the OpenTelemetry Collector must be allowed. Both steps apply to the Managed Agents setup known as a self-hosted sandbox.